# Same API, different result: four hosted habits to recheck

A self-hosted Claude Managed Agents server shares its routes, event stream, and error format with the hosted service, so one SDK serves both. Identical requests can still have different consequences.

## Archiving a vault or credential

The hosted service purges the secrets when you archive a vault or a credential. A self-hosted server makes no such guarantee when secrets live in a secret manager. The deletion there can fail while your request succeeds. The secret manager can also retain what it deleted: AWS Secrets Manager and Azure Key Vault both let you recover a deleted secret until the end of its recovery period.

## Setting a session budget

A budget's amount is given in cents, so "500" means $5. Your server measures spending with its own prices, and those start as Anthropic's list prices as of the release that you installed. Set your own prices if the budget has to count running time or apply to a model ID of your own.

## Giving an agent async tools

On your server, the agent issues every async tool call itself and writes no script for the purpose. Two setups call for sessions created without async tools: a model gateway, and Amazon Bedrock in AWS GovCloud.

## Using memory stores

Syncing memory stores is a task for your workers, which you deploy for a `self_hosted` environment and which poll it for work. Prepare them the way you would for memory stores in self-hosted sandboxes. The server also starts empty, so create the memory stores again and update their IDs in your client.